One Messages API call does not have to stop at a single tool server: it can reach multiple Model Context Protocol (MCP) servers together. If one of the tools on those servers returns an image, for instance a screenshot or a chart, the request can get that as well. Both behaviors come from Claude's MCP connector, which is in beta.